# Two Zoom bots on Linux compared: transcription and recording

Anthropic's knowledge-work-plugins repository on GitHub contains a partner-built Zoom plugin, and that plugin includes a guide titled "High-Level Scenarios for Meeting SDK Linux". The guide describes common bot architectures and patterns that remain stable across SDK versions, along with flexible approaches for handling API changes. Its first two scenarios share an opening step and then diverge.

**Purpose.** The transcription bot joins meetings to transcribe conversations in real time. The recording bot captures meetings with synchronized audio and video.

**Shared step.** Each bot starts raw recording after it joins, and this step is what enables access to raw data. In the transcription pattern, the trigger is the `onMeetingStatusChanged` callback reporting `MEETING_STATUS_INMEETING`. The bot then obtains the recording controller and checks before it starts:

```cpp
auto* record_ctrl = meeting_service->GetMeetingRecordingController();
if (record_ctrl->CanStartRawRecording() == SDKERR_SUCCESS) {
    record_ctrl->StartRawRecording();
}
```

**Subscriptions.** The transcription bot works with audio, which reaches it as a PCM stream at 32kHz through the `onMixedAudioRawDataReceived` callback. The recording bot subscribes to both audio and video.

**Destination of the data.** Audio from the transcription bot goes to a transcription service, and the resulting transcript is stored. The recording bot writes two files instead: YUV420 video frames go to `video.yuv`, and PCM audio goes to `audio.pcm`.

**End product.** A stored transcript is the output of the first architecture. The second ends with FFmpeg merging the video and audio files into one file, `output.mp4`.